Deshawn, who runs infrastructure for a small web shop, keeps several Claude Code sessions going in the background with nobody connected to them. He wants to know what happens when the MCP server command or the GitHub app setup command comes up in one of those sessions and there is no one present to answer.

The place to look is the agent view, where Claude Code lists background sessions. Claude Code 2.1.216 (July 20, 2026) changed background sessions so that `/mcp` and `/install-github-app` park a "needs input" request in the agent view when no client is attached. The condition matters: the parking behavior was described for background sessions without an attached client. On 2.1.216 or later, Deshawn checks the agent view for the "needs input" request to see which session is waiting for him.